**Q: Is the project tags Admin API open to every Claude organization? I'm sending the beta header and still getting 404.**

No. The Admin API for project tags is in beta for eligible Claude Enterprise organizations. If your organization doesn't have access to project tags, a List Project Tag Keys request (`GET /v1/organizations/apps/project_tag_keys`) returns `404`, even with the header in place. Two causes share that status: a missing beta header and an organization without access. First confirm that the header reads exactly `anthropic-beta: ce-project-tags-2026-10-09`. If it does, or if you're calling through an SDK or the `ant` CLI, which send the header for you, the next thing to check is whether your organization has access to project tags.